**My Claude Managed Agents session searched the web and I never turned that on. How come, and can I set `max_uses`?**

Web search ships enabled in the agent toolset of Claude Managed Agents, so no opt-in is involved. It comes without three things, though: `max_uses`, `citations` and `cache_control` aren't available there, so you can't cap searches with `max_uses`.

The Messages API works the other way around. Nothing is searched until you add a `web_search` tool to the request's `tools`, and that tool object is where settings like `max_uses`, domain lists and `user_location` live:

```json
{
  "type": "web_search_20250305",
  "name": "web_search",
  "max_uses": 5,
  "allowed_domains": ["example.com", "trusteddomain.org"]
}
```